A freelance developer inherits a client's Zoom app and finds that one of its dependencies is due for a version bump. She wants to know whether the Claude plugin she uses for Zoom work has guidance on that move. It does. The Zoom plugin, a partner-built Claude plugin in the GitHub repository anthropics/knowledge-work-plugins, helps plan, build and debug Zoom integrations, and it includes a skill called rivet-sdk. That skill holds a reference file on Rivet versioning and compatibility, which covers upgrades of the `@zoom/rivet` package. The file lives at `partner-built/zoom-plugin/skills/rivet-sdk/references/versioning-and-compatibility.md`. For the overall procedure, it tells readers to use the plugin's standard SDK upgrade workflow in `general/references/sdk-upgrade-workflow.md`. It then adds Rivet-specific material: an upgrade strategy, compatibility risks, version signals and a safe upgrade checklist.